Some organizations want Claude Desktop on 3P users to reach Vertex through the company's own identity provider instead of a Google identity. The app supports this by combining that provider's sign-in with a GCP STS (Security Token Service) exchange. This path becomes active when the workforce-pool provider audience is set in `inferenceVertexWorkforceAudience`, the "Workforce Identity audience" string key (since 1.10628.0, and consent-required when a bootstrap server delivers it).